**Our coding agent has run happily on Claude Opus 4.7 for ages. I tried 4.8 and it didn't seem to fix more bugs, so is switching pointless?**

Your impression of quality agrees with what Anthropic measured, but the bill did change. On a 478-problem subset of SWE-bench Pro, a coding benchmark, Claude Opus 4.8 solved the same share of tasks as Claude Opus 4.7 and did so for 14% less per solved task. The benefit of that upgrade appeared as lower cost for equal results.

Each model was run once at its shipped defaults, between August 17 and 19, 2026, and costs were priced as a customer is billed. Since that is one run per model on one benchmark, compare cost per completed task on your own workload before deciding.